Model support for the memory tool, the Claude Platform feature that lets Claude store and retrieve files across conversations, spans all Claude 4 and later models. These model IDs are listed as supported:

```text
claude-fable-5-2
claude-mythos-5-2
claude-fable-5-1
claude-mythos-5-1
claude-fable-5
claude-mythos-5
claude-mythos-preview
claude-opus-5-6
claude-opus-5-5
claude-opus-5
claude-sonnet-5-6
claude-sonnet-5-5
claude-sonnet-5
claude-haiku-5-5
claude-haiku-4-5-20251001
claude-opus-4-8
claude-opus-4-7
claude-opus-4-6
claude-sonnet-4-6
claude-opus-4-5-20251101
```

An application using one of them adds the tool to its request and runs the file operations itself, since the tool is client-side.